For Google Business Profile, the Windsor.ai for Social Media plugin does more than publish local posts. According to its Claude marketplace listing, it can also update the profile's hours and its listing details. The plugin makes these changes from Claude through Windsor.ai, alongside its ability to reply to Google reviews.